**There's nothing to translate in our case: Microsoft Foundry uses the same ID that our agents already name. Can we leave the overrides empty for a model released after our self-hosted Claude Managed Agents server?**

No, the model still needs an entry. Agents name models by Claude API ID, and on `foundry` or `vertex` (Google Cloud), a model newer than the self-hosted server's release has to be added to `model_id_overrides`. That holds even when your account uses the Claude API ID unchanged.

In that situation, the entry maps the Claude API ID to itself, so the same string appears on both sides. Finding a newer model in the provider's model list with no settings change is what usually happens on `anthropic` and `bedrock`, not on these two providers. Restart your servers after adding the entry.